**Q: How much damage could a leaked environment key do in self-hosted Claude Managed Agents? I thought it only covered one session.**

Its reach is wider than that. An environment key can read events and post tool results in every session in its environment. If the key sits inside a sandbox, code that the agent runs there can call the server with it, read other sessions' events, and post tool results to them. Roles don't stop this, because they apply only to requests made with a caller's own token.

Two rules follow: run each session in a sandbox of its own, and keep the environment key out of that sandbox. The getting-started stack and the Kubernetes deployment stack both follow these rules.